**Builds in our self-hosted Claude Code sessions keep failing with "Resource temporarily unavailable", even in sessions doing small tasks. What could that be?**

Check your process and thread limit. That text is the standard message for `EAGAIN`, which a call returns when the kernel refuses a new process or thread. Once the sessions sharing a limit reach it, commands, builds and tests in any of them can fail, so a session doing light work can be affected too.

Resize the limit by measuring what one session needs, multiplying by the number of sessions that share it, and leaving extra room for larger builds. Claude Code self-hosted environments, which run cloud sessions on runners in your network, are in public beta on Team and Enterprise plans.